Output that code reads in Claude Code's Code Mode without returning it to Claude can reach an OpenTelemetry backend and still be missing from the logged API traffic. It can arrive when `OTEL_LOG_TOOL_CONTENT` or `OTEL_LOG_TOOL_DETAILS` is set, the variables that export tool content and tool arguments. The logs that can lack it are the raw Messages API bodies enabled by `OTEL_LOG_RAW_API_BODIES`. Inspecting those bodies alone therefore may not reveal all that the two tool variables export.

```bash
export OTEL_LOG_RAW_API_BODIES=1   # can lack the unreturned output
export OTEL_LOG_TOOL_CONTENT=1     # backend can receive it
```